**Q: My MCP server will only offer poll and push for events, no webhooks. How much of the security threat model still applies to me?**

The payload and authorization parts apply. SEP-3415, the Model Context Protocol (MCP) Events Extension (created 2026-10-05, status Final), has three delivery modes: poll (`events/poll`), push (`events/stream`) and webhook (`events/subscribe`). Payload threats, such as prompt injection, and authorization threats, such as continued delivery after access is revoked, apply to all three.

The remaining threats, including SSRF (the server coerced into requesting internal hosts), forged deliveries and replay of captured deliveries, are specific to webhook mode. Webhook is the only mode in which the server makes outbound requests to URLs supplied by the client.